**Troubleshooting: "My MCP tool behaves differently per call, and a fixed annotation doesn't describe it"**

*Symptom.* You maintain a Model Context Protocol (MCP) server with a tool that only reads data for some calls and deletes data for others. You want an annotation (a hint describing the tool, such as `readOnlyHint` or `destructiveHint`) that reflects each call, or one attached to the tool's response.

*Explanation.* What you are describing maps to two questions that the MCP Tool Annotations Interest Group lists as open. An annotation that varies between invocations is called a runtime annotation, and whether MCP should add these is undecided. Whether to add annotations on tool responses is a separate undecided question. The existing set is `readOnlyHint`, `destructiveHint`, `idempotentHint` and `openWorldHint`.

*A tempting alternative.* Asking for a fifth fixed hint leads to two more open questions. One is whether extra static annotations deserve standardizing at all, and which would be useful to both server and client authors. The other is granularity: should MCP keep a few well-defined hints, or move to a richer, extensible vocabulary?

*What to do.* Share the case with the group, since gathering real-world use cases is part of its scope. Its repository is `modelcontextprotocol/experimental-ext-tool-annotations` on GitHub. The group can recommend a direction, but only the SEP process changes the specification.